**Q: We're building an annotation tool on the Claude API and want the least fragile way to get boxes that line up. What would you do?**

Resize the image yourself before sending it, to exactly the size Claude would have resized it to. That is the most reliable approach. The target is the largest aspect-preserving size within the model's limits: 2576 px long edge and 4784 visual tokens for Claude 4.7 and later models, 1568 px and 1568 tokens for all others, with tokens counted as `ceil(width / 28) * ceil(height / 28)`.

Because the image you send already fits, Claude doesn't shrink it, and the returned coordinates apply as they are to your resized copy. Scaling is needed only to mark the original file, using `x_original = x * original_width / resized_width` and the same for y.